Oksana's whiteboard app opens from the Artifacts page in Claude on the web, but it shows up inside the conversation. She expected it to fill the screen, since drawing needs room.

Her app is an MCP App launched from an entry point, a mark on a connector's tool that lets people open the app without asking Claude. On the web, Claude shows the view (the rendered instance of the app's UI) full screen when the view supports `fullscreen`. Without `fullscreen`, the view appears in the conversation, which is what she sees.

Her app declares `availableDisplayModes` and left that mode out. The fix is to include `fullscreen` among the declared modes. Any developer who declares `availableDisplayModes` for an app opened from an entry point should include it to get the full-screen view on the web.